**Q: Will there be downtime when our Claude Team plan switches to sales-assisted Enterprise? Do regular users need to do anything, or only admins?**

Expect a short interruption. While provisioning is running at cutover, your users won't be able to get into Claude. There is also a step for everyone afterward: once the migration has completed, all users should log out and then log back in, and that covers admins and standard users alike. Logging in again refreshes each person's session and clears any legacy settings that were cached. It helps to tell the whole organization about both the outage and the logout step ahead of the go-live date.